A startup founder preparing a board presentation wants to explain why faster engineering matters to the business, and she looks for an executive who has made that argument.

Tran Ba Vinh Son, Group Company CTO at Money Forward and Manager of MEPAR (Money Forward Engineering Productivity AI Research), made it in Anthropic's Claude Code case study. "Speed is our core value and moat," Son said. "Developer productivity is therefore a business strategy: the faster we turn ideas into reliable products, the stronger our competitive position."

Son credited Claude Code with compressing cycle times, elevating code quality and letting small teams ship bigger features with confidence. The CTO also described a goal: "Our vision is an AI-assisted development model where Claude is an integral teammate across planning, implementation, testing, and operations." Son presented that model as how Money Forward scales innovation.